Priya administers a shared Linux build server that her team reaches through Claude Desktop SSH remote sessions. She has just written `/etc/claude-desktop-ssh/settings.json`, the file that limits how long Claude Code engines run with no connection, and she wants proof that it took effect.

The remote servers' logs on the host show it. She connects once from Claude Desktop, waits a minute, and then runs this command as the SSH user in a terminal on the host:

```bash
for log in ~/.claude/remote/run/*/remote-server.log; do echo "$log"; grep '\[Server\].*claude-desktop-ssh/settings.json' "$log" | tail -n 1; done
```

For each device that has connected, the command prints the last line that the device's remote server logged about the file. Priya ignores any line from before she wrote the file. The limit works on Linux hosts and requires Claude Desktop 6.6395.0 or later on each connecting device.